**When `error.details.error_code` is absent**

`error.details.error_code` labels many message thread failures on the Claude Messages API, but a handler can't assume it exists. In this beta (header `message-threads-2026-08-12`), where the server keeps a conversation between requests, some 400 responses arrive without it. Examples are a continue request that omits `previous_message_id` and one that sends `system` or `tools`. This `thread` value produces such an uncoded 400:

```json
"thread": {"type": "continue"}
```